Suppose a self-hosted worker for Claude Managed Agents (the SDK `EnvironmentWorker` in Python, TypeScript or Go) claims a work item from the queue and then cannot mount an attached memory store. It responds by failing that work item. Code that watches the session for an error event sees nothing, because none is emitted in this case. What does appear is the session's state: its status is `idle`, and its stop reason is `requires_action`.